Devin Review, an agent that reviews diffs, became "significantly more effective" with Claude Opus 4.6 and its 1M-token context window, according to the customer behind it, as quoted by Anthropic. Large diffs had not fit in a 200K context window, so the agent had to chunk context, which led to more passes and loss of cross-file dependencies. With 1M context the team feeds in the full diff and gets higher-quality reviews from a simpler, more token-efficient harness.